A staff engineer has to tell his director how long a big rewrite might take with an AI agent, and he has no past project to compare it with. Two durations from Datadog give him reference points. According to the July 2026 claude.com article "How Datadog built a 'universal machine tool' for Claude Code," Datadog engineers using Claude Code refactored a custom protobuf parser in three days. They also rewrote a metrics control from FoundationDB to Postgres in under three months.

Both jobs fall under "large refactors," one of four categories of Claude Code work at Datadog, and they range from days to months. He should also pass along that Datadog saw work become more complex to generate and more ambiguous to verify as it moved across those categories.